Shifting a job onto another cell means switching that cell from whatever it was running, and the switch has a cost. One worked example runs job 4471 on cell B instead of cell A and notes that cell B was on 4390's finishing pass, so the changeover is about 40 minutes on that tooling. A move lacking this detail looks free and does not count as checked, and a cost that truly cannot be estimated must be declared as such. The rule, along with naming the job, its origin and its destination, belongs to the daily-production-report skill in Anthropic's Claude for Manufacturing plugin.